IT staff and admins who run Claude Desktop on a third-party cloud gained a way to view usage by Cowork project tag, for example by client, in December 2026. Anthropic recorded the change in the Claude changelog on December 8, 2026, and marked it as a beta. The changelog lists Desktop as the surface and "IT and admins" as the department. The feature is called Cowork usage tags.